**Q: Tested the flow, clicked "Link and authorize", and landed straight back in my own app. Did I miss a step?**

You didn't. On the approval page for Linked billing, the beta Claude Platform OAuth feature that lets a customer's Claude organization pay for your app's usage, **Link and authorize** is the final action. The browser then returns to your app, and Anthropic shows no confirmation screen in between. If you want the person to see a success message at that moment, it has to appear in your app. Separately, Anthropic emails the Admin and Billing members of the customer's organization when the connection is made.